While preparing OAuth for a study-group assistant, a university lab coordinator needs to know which permissions the Zoom MCP server deals in. A scope is the named permission an access token carries.

The tool reference in the Zoom plugin (anthropics/knowledge-work-plugins) records that the protected-resource metadata for the main Zoom MCP server advertised seven scope families:

```
ai_companion:read:search
meeting:read:assets
meeting:read:search
cloud_recording:read:content
cloud_recording:read:list_user_recordings
docs:write:import
docs:read:export
```

The reference ties six of them to individual tools as verified scopes. For example, `meeting:read:search` goes with `search_meetings`, `cloud_recording:read:list_user_recordings` with `recordings_list`, and `docs:write:import` with `create_file_with_content`, which lives on the Zoom Docs server. She can match each tool she plans to use against this list.